**My teammate builds the lite hill-climbing report and I use the full viewer. Will we get different per-case score tables?**

You will get matching tables from the same results. In the eval hill-climbing loop for a Claude-powered app (`/claude-api hillclimb`), the per-case table is `trajectory/scores.tsv`, and the report builder produces it. The full and lite builders derive it identically, working from the `results.jsonl` files that each round leaves behind. The eval runner has no part in writing it, so nobody needs to add export code there. Since the table is always computed from the recorded results, it cannot drift away from them.